**New to this: what does a cost search across Claude tiers look like when the task is routine rather than hard?**

It can be very short. The search walks a grid in which each cell is one Claude model tier at one effort level, stepping down a tier whenever a cell clears the eval's quality floor. Replayed on a measured migration with an ordinary-workload eval, the walk reached the eventual cost winner in two cells. The entry cell, the highest cost-plausible new-generation tier at low effort, passed. The tier below then passed at low effort too, although only once the prompt was clean. Next the walk would probe one more tier down, which the real migration never tested. Your path may differ, so re-measure on your own eval.